**Template variables of `hwchase17/xml-agent-convo`**

The `hwchase17/xml-agent-convo` prompt, a LangChain hub prompt for conversational XML agents, has four template variables: `agent_scratchpad`, `chat_history`, `input` and `tools`. One of them, `chat_history`, is partially set to an empty string. The Claude Cookbook's Python tutorial "Claude RAG agents with LangChain v1" (March 14, 2024, langchain 0.1.11) printed the downloaded prompt, and these fragments of the output show both points:

```python
input_variables=['agent_scratchpad', 'chat_history', 'input', 'tools']
partial_variables={'chat_history': ''}
```